**The File ID as a Handle: How the Claude Java SDK Links Files and Messages**

Two parts of Anthropic's Java SDK meet when Claude is given an uploaded document, and a single identifier joins them. The package names show the division. `com.anthropic.models.files` holds `FileUploadParams`, which describes an upload, and `FileMetadata`, which describes the result. `com.anthropic.models.messages` holds `DocumentBlockParam`, a document block that belongs in a message.

On the files side, `client.files().upload(...)` receives the built parameters and returns a `FileMetadata`. Its `id()` identifies the uploaded file. On the messages side, the builder method `fileSource(...)` accepts that ID, so the block points at the uploaded file.

```java
import com.anthropic.models.files.FileMetadata;
import com.anthropic.models.files.FileUploadParams;
import com.anthropic.models.messages.DocumentBlockParam;
import java.nio.file.Paths;

FileMetadata manual = client.files().upload(
    FileUploadParams.builder()
        .file(Paths.get("/path/to/manual.pdf"))
        .build());

DocumentBlockParam block = DocumentBlockParam.builder()
    .fileSource(manual.id())
    .build();
```

Here `client` is the SDK client. The calls need Java SDK 2.56.0 or later and carry no beta header, because the Files API has left beta.

The ID is useful beyond messages. Three management methods on `client.files()` take it as their `String fileId` argument: `.retrieveMetadata(String fileId)` for the file's metadata, `.download(String fileId)` to download, and `.delete(String fileId)` to delete the file. The remaining method, `.list()`, lists files and is called without a file ID. An application that keeps the value of `manual.id()` therefore has the argument it needs both for building a document block and for those three calls.